# Post-incident review: workflows switched back on by a config sync

**System.** A release-notes drafting agent on Claude Managed Agents (beta, `managed-agents-2026-04-01`), configured with the `multiagent_20261001` type. It is a simple agent that takes one merged change and writes one paragraph.

**Intended state.** The owner had asked to keep costs down, so the agent carried this setting:

```json
"workflows": {"type": "disabled"}
```

That value is what turns off dynamic workflows, the feature that lets an agent start a workflow run involving several agents. It has to be set on purpose, since this type enables workflows by default. Simple agents should have it off anyway, because every agent in a run uses tokens and a one-paragraph task has no need for a run.

**What happened.** The team's sync script was rewritten to serialize every known field, filling unset ones with `null`. The old script dropped unset fields, and updates that leave `workflows` out keep disabled workflows disabled. The new script sent `workflows: null`, and an update with that value enables them.

**Second finding.** After the change the agent had workflows on and nothing in its `system` prompt about them. That combination should not ship. The setting gives an agent the ability to start a run, and a system-prompt line has to tell it when to use that ability.

**Rejected fix.** One engineer proposed keeping workflows and adding "Always start a workflow run." The line must be conditional, limited to tasks that need a run, because of the tokens that each participating agent consumes.

**Actions.**
1. Restore `workflows: {"type": "disabled"}`.
2. Make the script omit `workflows` or send the disabled value, and never send `null` for this agent.